A smaller model or a lower effort setting makes a Claude API agent faster at the price of some accuracy. Removing round trips, for example by prefetching the lookup every task starts with or returning bigger pages for long results, also saves time, yet it leaves the model's reasoning alone and usually reduces spend. That difference sets the order of work recommended in Anthropic's latency optimization cookbook: fix the agent loop first, and only then change the model.